Trust slots are the `autoMode.environment` entries that name what Claude Code's auto mode classifier treats as inside your boundary. There are six: Trusted repo, Source control, Trusted internal domains, Trusted cloud buckets, Key internal services, and Internal package registry. Trusted repo and Source control default to the working repository and its configured remotes. The other four default to `None configured`, so nothing else is trusted until you add it.